To let a research assistant look things up online and open what it finds, enable two tools by name when creating the agent in Claude Managed Agents (beta): `web_search` and `web_fetch`. Each gets `"enabled": True` in a `configs` list, and an `auto` permission policy can be set under `default_config`. Both keys belong to the toolset whose type is `agent_toolset_20260401`, shown here for the Python SDK.

```python
tools=[{"type": "agent_toolset_20260401",
        "default_config": {"permission_policy": {"type": "auto"}},
        "configs": [{"name": n, "enabled": True} for n in ("web_fetch", "web_search")]}]
```